**Storing thinking-budget status: per model, or per model and cloud?**

*I'm designing a lookup table for our gateway. Can the extended thinking status of, say, Claude Sonnet 4.6 differ between providers, forcing a two-key lookup?*

One status per model is enough. For extended thinking (a `budget_tokens` budget set on a Messages API request), Claude Opus 4.6 and Claude Sonnet 4.6 are deprecated wherever they appear. Claude Opus 4.5 and Claude Haiku 4.5 are available wherever they appear.

What needs the platform key is presence. Amazon Bedrock (the offering other than bedrock-runtime) and Azure-hosted Microsoft Foundry list only Claude Haiku 4.5, and Claude Mythos Preview shows up only on the Claude API. So keep a status per model and a model list per platform. Have the gateway block budgets for Claude 4.7 and later, which return a 400 error.